When Omar's formula tool for a solar-installation estimator meets something it cannot handle, it reports only that the name is unknown. His agent then guesses another spelling, fails again, and keeps guessing.

The Claude Cookbook "Tool evaluation" notebook (September 10, 2025; Python, Anthropic SDK) asks its agent to comment on any errors it met while using a tool, and prints those comments in each task's Feedback field. In the sample report, the agent (loop set to `claude-sonnet-4-6`) needed 16 calculator calls for a pH task. Its feedback said that the error messages indicated missing functions but gave no alternatives or guidance on supported syntax, and it recommended more helpful error messages that suggest the correct syntax.

Omar can follow that recommendation by rewriting his errors to name what is accepted, then rerunning the evaluation and reading the new feedback and call counts.